**Q: I assume that if the data is too big, the Common Room roi-attribution skill attributes a sample of deals and scales it up to our whole funnel. Correct?**

That is mistaken. The skill tells Claude never to estimate attribution from a sample and present it as a total.

According to the skill, whole-funnel attribution isn't possible yet, because rep action rows can't be filtered by account, contact or domain. When a question needs that kind of attribution, Claude is instructed to say so up front and offer the closest available path. Those paths include account-level attribution for one rep, segment or month, and outcomes plus an activity trend labelled as correlation.